**Q: How much text should surround code cells in a Claude Cookbooks notebook, and does it go above or below?**

Both above and below. The cookbook-audit style guide in anthropics/claude-cookbooks asks for an explanation on each side of a code block, and the two do different jobs. Before the block is introduced, the notebook should explain what the code is about to do. After the block is run, it should explain what was just learned. The guide sets no length for either passage, though it does tell authors to avoid both code without context and over-explaining the obvious.